**True or false: five statements about Claude Tag settings**

These statements concern the Claude Tag API, a beta for Claude Enterprise organizations that configures Claude Tag, the Slack teammate form of Claude.

**1. "Settings live only on workspaces and channels."**
False. There are three levels. The organization's Slack defaults sit in claude.ai, a workspace inherits from those defaults, and a channel inherits from its workspace.

**2. "One inheritance rule covers every setting."**
False. Each setting follows a rule of its own. A channel is able to switch Claude on even though its workspace keeps Claude off, whereas a channel's instructions are added to the workspace's instructions.

**3. "After I set up a channel through the API, Claude is a member of it in Slack."**
False. Setup assigns the channel an ID in the API and saves its settings. Adding Claude to the Slack channel is not part of it.

**4. "A channel's `settings` object leaves out inherited values."**
True. It contains what the channel itself stores and nothing from the levels above. Its fields are `enabled`, `instructions`, `model`, `environment_id`, `guest_policy`, and `reply_mode`, the same six that appear on a workspace object. The neighboring `sources` object tells you which level each stored value comes from.

**5. "`"enabled": null` means that Claude is off in the channel."**
False. A `null` there means the channel inherits the on-or-off state. Claude might be on or off, and the way to find out is to read what applies in the channel.